Two needs on Claude Platform sound related but lead to different names. Uploading a file or reusing a container is a matter for the Code Execution tool. Having tools invoked from code, following a script execution model, is a different capability, and it is called Programmatic Tool Calling, which is shortened to PTC.